"What string do I put in the config?" asks the engineer behind a hotel concierge bot that calls the Claude API for most guests and Amazon Bedrock for one large chain. The bot runs on Claude Fable 5.1 and is moving to Claude Fable 5.2.

For the Claude API, and for every other platform apart from Amazon Bedrock, the change in Python is one line:

```python
model = "claude-fable-5-1"  # Before
model = "claude-fable-5-2"  # After
```

The chain's deployment needs its own value. Amazon Bedrock takes an inference profile ID, such as this one:

```python
model = "global.anthropic.claude-fable-5-2"
```

That request must go to the `bedrock-runtime` endpoint, which is the only Bedrock endpoint that serves Claude Fable 5.2. The engineer therefore keeps two config entries and confirms which endpoint the Bedrock client calls.